`auth_token=` and `environment_key=` are the two Python parameters that both receive `ANTHROPIC_ENVIRONMENT_KEY` when an SDK worker serves a Claude Managed Agents self-hosted environment. The first goes on the client. The second goes on `EnvironmentWorker`, the helper that polls for work and executes tools. In TypeScript the names are `authToken` and `environmentKey`.

```python
import os
from anthropic import AsyncAnthropic
from anthropic.lib.environments import EnvironmentWorker


async def main() -> None:
    environment_key = os.environ["ANTHROPIC_ENVIRONMENT_KEY"]
    async with AsyncAnthropic(auth_token=environment_key) as client:
        # "..." stands for the worker's other arguments
        worker = EnvironmentWorker(..., environment_key=environment_key)
```

Console-generated keys don't work on Claude Platform on AWS or Claude Models on Google Cloud (Anthropic managed).